**SessionEnd, PreCompact and Notification hook events**

SessionEnd, PreCompact and Notification are three Claude Code hook events described in the hook-development skill of Anthropic's plugin-dev toolkit. A hook is event-driven automation that executes in response to such an event.

- **SessionEnd** runs when the session ends and is used for cleanup, logging, and state preservation.
- **PreCompact** runs before context compaction and is used to add critical information to preserve.
- **Notification** runs when Claude sends notifications and is used to react to user notifications.